Midway through a quote, a buyer emails an updated request with new quantities. On another job, a purchasing agent replies to two of five questions and ignores the rest. The sales engineer handling both wants to know whether either job has to start over or wait.

Neither does under the rfq-to-quote skill of the Claude for Manufacturing plugin. A revised RFQ (request for quote) that arrives mid-chain supersedes the original, and the chain resumes against the revision instead of running twice. When a customer answers only some questions, the chain re-scores its bid/no-bid recommendation on what arrived and keeps the remaining questions open. The skill treats partial answers as normal.